# Self-test: availability and defaults of Managed Agents multiagent orchestration

Mark each statement about Claude Managed Agents true or false, then read the answer.

**1. Multiagent orchestration is generally available on the Claude API.**
False. It is in beta, under the beta header `managed-agents-2026-04-01`. Beta status also applies on Claude Platform on AWS, Claude Models on Google Cloud (Anthropic managed) and Amazon Bedrock.

**2. The definition fragment `{"multiagent": {"type": "multiagent_20261001"}}` works on Amazon Bedrock.**
False. Bedrock takes only the `coordinator` type in the `multiagent` block, and it offers no advisor models.

**3. Where that fragment is supported, delegation must still be switched on by hand.**
False. `subagents` and `workflows` are enabled by default. So is the `inline_agents` setting under each, which governs agents that the agent or a workflow defines itself.

**4. Haiku models are supported.**
True: `claude-haiku-5-5` and `claude-haiku-4-5-20251001`.

**5. Sonnet support begins with `claude-sonnet-5`.**
False. `claude-sonnet-4-6` is supported alongside `claude-sonnet-5`, `claude-sonnet-5-5` and `claude-sonnet-5-6`.

**6. Seven Opus models are supported.**
True: `claude-opus-4-5-20251101`, `claude-opus-4-6`, `claude-opus-4-7`, `claude-opus-4-8`, `claude-opus-5`, `claude-opus-5-5` and `claude-opus-5-6`.

**7. Opus, Sonnet and Haiku are the only supported families.**
False. Fable contributes `claude-fable-5`, `claude-fable-5-1` and `claude-fable-5-2`. Mythos contributes `claude-mythos-preview`, `claude-mythos-5`, `claude-mythos-5-1` and `claude-mythos-5-2`.

**8. Transcripts disappear when the work is done.**
False. Sessions are stateful resources, and their transcripts persist until you delete them. The feature is not eligible for ZDR (zero data retention), apart from self-hosted Managed Agents under Legacy ZDR.